`/skill-creator` has two jobs in the upkeep step (Step 5) of Anthropic's single-agent-loop-kit, where it is one of the commands for keeping an agent's skill library healthy.

```
/skill-creator
```

The first job is drafting new skills. The second is auditing the skills that already exist, looking for descriptions that are vague or that overlap with one another.